Failed requests stay failed and retention clocks don't pause when a Claude Platform workspace's encryption key is revoked or disabled for a while. After the key is turned back on, nothing replays the requests that were rejected during the gap, and the time without a working key counts toward retention periods. This is how a customer-managed key (CMEK), the key you hold in your own key management service, behaves on re-enabling. Enterprise Frontier Safeguards, which can give access to CMEK, is in beta.